Late in a debugging session, a backend engineer scatters quick output statements through a container's startup script, redeploys, and sees none of them in the cloud logs. The script is `bedrock_entrypoint.py` in Anthropic's Long-Horizon Coding Agent Demo, the archived riv2025-long-horizon-coding-agent-demo repository from AWS re:Invent 2025.

The onboarding guide explains that `print()` statements in that file write to stdout but do not appear in CloudWatch. Only the Python `logging` module is hooked by OTEL (OpenTelemetry) auto-instrumentation, so she should call `logger.info()` instead. The file sets up its logger this way:

```python
logging.basicConfig(level=logging.INFO, format='%(asctime)s [%(name)s] %(levelname)s %(message)s')
logger = logging.getLogger("agent.entrypoint")
# Use: logger.info("...") NOT print("...")
```

The logger name `agent.entrypoint` appears in CloudWatch events, which lets her filter for the relevant entries. The guide warns that added `print()` calls make production issues very hard to debug.